Nadia maintains a veterinary clinic chain's appointment-notes assistant. The data lives in the chain's own Amazon S3 bucket, and she wants to know when Anthropic last used the IAM roles she created. She was about to ask for a custom logging job.

She doesn't need one. With customer-owned storage on Amazon S3, part of Claude Platform's Enterprise Frontier Safeguards (in beta), AWS CloudTrail records a call in her own AWS account every time Anthropic assumes one of her roles. To see those calls, she opens CloudTrail **Event history** and switches the region to `us-east-2`. The region setting matters because Event history displays a single AWS region at a time, and `us-east-2` is where these records appear. They stay available for 90 days, with nothing to set up first.